A travel agent's booking helper needs to enter a city name into a search box on an airline's website. The developer who built it on the Claude Messages API browser toolset looks for a place to name the box in the request and finds none.

That is how the `type` action is defined. Its input, `BrowserTypeInput`, has a `text` string and an optional `tab_id`, and the action types that literal string at the current focus. The destination is whatever has focus on the page, so the input carries no target. Since the string is literal, key presses and chords belong to the separate `key` action instead.

The input for entering the city:

```json
{"text": "Lisbon"}
```

The surrounding `tool_use` block carries `name: "type"` and `toolset_name: "browser"`.